**Troubleshooting: Adding a GitHub Repository in Claude**

This entry covers the GitHub integration in the Claude apps, which lets Claude read repository files in a chat or a project.

**Symptom: the + menu in a chat has no Add from GitHub option.**

*Cause:* Claude shows **Add from GitHub** only once your GitHub account is connected.

*Fix:* Open https://claude.ai/customize/connectors/integration-github. The page shows either **Connect** or **Add** for GitHub, so select whichever one you see. Return to the chat and open the **+** menu again.

**Symptom: on a Team or Enterprise plan, the GitHub integration's page won't open or won't let you connect.**

*Cause:* On these two plans, connecting a GitHub account is possible only while GitHub is turned on for the organization.

*Fix:* Ask someone who manages your organization's settings to turn GitHub on in **Organization settings > Connectors** (https://claude.ai/admin-settings/connectors). Then try the connection again.

**Symptom: you pick or paste a repository and see "Claude cannot access that resource."**

*Cause:* Claude couldn't reach that repository. If the repository does exist, the most likely explanation is that it's private and Claude hasn't been given access yet.

*Fix:* Select the **here** link in the message, which opens the Claude GitHub App installation page on GitHub. You can grant access yourself, to all of your repositories or only to specific ones. For a repository owned by a GitHub organization you don't administer, request access instead, and GitHub emails the organization's administrators. After access is granted, pick the repository again.